**Picking up new or edited skills mid-session in Claude Code**

Suppose you add a skill on disk, or edit an existing one, while a Claude Code session is open. You can make it available without restarting by having Claude Code scan its skill and command directories again, which is the job of `/reload-skills`. Its report states the number of available skills along with the number added or removed.